The Claude Code Analytics API covers cost as well as activity: it reports token usage and estimated costs, each broken down by Claude model. The cost figures are estimates. Data from this Admin API endpoint can be exported to build executive dashboards and reports for management teams, and it supplies metrics for justifying and expanding Claude Code adoption inside an organization.